Two login systems are connected to his retailer's Claude parent organization, yet Rafael finds that staff at the company domain still use only the first. The domain hasn't been pointed at the second.

That routing step completes split domains, in which one verified domain signs in through several identity providers (SSO applications). The feature is in beta for parent organizations enrolled in centralized management, on Enterprise plans and Claude Platform.

Rafael opens the **Domains** page and selects the pencil icon in the **SSO sign-in at** column. He selects every provider the domain should sign in through, clears any it should stop using, and selects "Save".

Roles come next, in each child organization's admin settings. Under **User provisioning**, the admin chooses SCIM directory sync and turns on **Enable group mappings**, then selects + on a role, assigns a group and chooses its identity provider.